**curl example for `POST /v1/organizations/spend_limits`**

This curl command calls the Claude Enterprise Admin API (public beta; Enterprise plans with usage credits enabled) to set a per-user spend limit. It passes an Admin API key with the `write:spend_limits` scope in the `x-api-key` header and sends a JSON body with the member's scope and an `amount` of `"75000"` in minor units.

```bash
curl -X POST "https://api.anthropic.com/v1/organizations/spend_limits" \
-H "x-api-key: $ANTHROPIC_ADMIN_KEY" \
-H "content-type: application/json" \
-d '{"scope": {"type": "user", "user_id": "user_01AbCdEfGh"}, "amount": "75000"}'
```

Because `period` is omitted, the default of `"monthly"` applies.